Updated protected resource metadata can tell an MCP (Model Context Protocol) client that the authorization server is now a different one. If the client holds pre-registered credentials or persisted credentials from Dynamic Client Registration (deprecated as of protocol version `2026-07-28`), reusing credentials issued by another authorization server is forbidden at the MUST NOT level, and registering again with the new server is a MUST. Clients identified by Client ID Metadata Documents skip that step. The specification calls this rule authorization server binding.